Thinking between one tool call and the next is something the Claude API began supporting in beta on May 22, 2025. Consider an agent that calls a search tool and then a second tool: the feature gave Claude room to think between those two calls. Anthropic called it interleaved thinking, and a developer switched it on at launch with the beta header `interleaved-thinking-2025-05-14`.